`anthropic_skill` is a data source in the Anthropic Terraform provider, which is installed from the source address `anthropics/anthropic`. It reads a skill and accepts two arguments, both optional. The first, `skill_id`, is a String holding the skill's unique identifier. The second, `find_one_by`, is of type Attributes and holds a nested filter. The provider is public beta pre-release software, and Anthropic warns that breaking changes may require updates to a configuration.

```hcl
data "anthropic_skill" "example" {
  skill_id = var.skill_id
}
```